# Exercises with answers: writing Agent Skill instructions

Each exercise concerns an Agent Skill, a set of instructions in `SKILL.md` that Claude reads when the Skill becomes relevant.

**Exercise 1.** A Skill produces analyses of very different subjects. Every report should look familiar, but a rigid outline would fit some of them badly. What do you write?

*Answer.* Apply the template pattern, which hands Claude the output format at a strictness suited to the need. Adaptation is useful here, so the template is flexible guidance, introduced with "Here is a sensible default format, but use your best judgment based on the analysis":

```markdown
# [Analysis Title]

## Executive summary
[Overview]

## Key findings
[Adapt sections based on what you discover]

## Recommendations
[Tailor to the specific context]
```

Add a line that allows sections to be adjusted for the analysis type.

**Exercise 2.** A help-article Skill contains no code, only `SKILL.md` and `STYLE_GUIDE.md`. Design its quality check.

*Answer.* Treat the style guide as the validator, with Claude checking by reading and comparing. Draft to the guide. Review terminology consistency, example format and required sections. Note any issue with a specific section reference, revise and review again. Finalize only when every requirement is met.

**Exercise 3.** Write one input/output pair for a commit-message Skill, plus its closing rule.

*Answer.* For the input "Added user authentication with JWT tokens":

```
feat(auth): implement JWT-based authentication

Add login endpoint and token validation middleware
```

The full Skill offers several such pairs and ends with the style rule "type(scope): brief description, then detailed explanation."